Changing only the model ID when going from Claude Haiku 4.5 to Claude Haiku 5.5 can leave three sources of 400 errors in the request. Text that pre-writes the start of the assistant's reply (a prefill) and a fixed thinking budget (`budget_tokens`) both work on Claude Haiku 4.5 under any API version and are refused by Claude Haiku 5.5. A `fallbacks` list is refused too, as server-side fallback is not offered for Claude Haiku 5.5. Note also that Claude Haiku 4.5 takes `temperature`, `top_p` and `top_k` on API version `2023-06-01` alone.